**Reviewing a coworker's Python PR for Claude Tag. The goal is just to permit `POST`, so why are `GET`, `HEAD`, and `OPTIONS` repeated here?**

```python
client = anthropic.Anthropic()

domain = client.beta.organization.claude_tag.bundles.domains.update(
    "apr_01Tk7mWb4XcQ9dF2yLs8Vn3e",
    bundle_id="capp_011CZkZjLP1cWxj5EtMmdgbq",
    match={"methods": ["GET", "HEAD", "OPTIONS", "POST"]},
)

print(domain.match.methods)
```

Your coworker has it right. When you update a domain entry (a Bundle's allow or block rule for hosts), a list in the request replaces the stored one, so a method survives only if it is sent again. The hosts are a different case: they aren't in this request, so they keep their values. Printing `domain.match.methods` shows the four methods that the entry now matches. This call belongs to the Claude Tag API, a beta limited to Claude Enterprise organizations.